A weather voice assistant uses thinking and a forecast tool. Its developer expects Claude's fresh answer to be stored in the prompt cache the moment it is generated and can't find it in the cache counts.

A Claude API request caches its own request content and leaves out the response. In this sketch, `cache=True` is shorthand for a block marked for caching:

```text
Request 2:
User: ["What's the weather in Paris?"],
Assistant: [thinking_block_1] + [tool_use block 1],
User: [tool_result_1, cache=True]
Response: [thinking_block_2] + [text block 2]
```

The cache from this call holds four things: the user's question, `thinking_block_1` (Claude's earlier reasoning), the `tool_use` block, and the tool result. The newly generated `thinking_block_2` and `text block 2` are output, so this request doesn't cache them. They become request content when the assistant sends them back as an assistant turn in a later call.